At a public aquarium, the engineer who maintains Claude's link to the tank-sensor database offers to audit it alone so that the director of operations can skip the call. The tunnel check for a Claude Enterprise MCP tunnel divides the work between two roles, so the director, who is an Owner (an Owner or Primary Owner), is needed.

The engineer who runs the tunnel stack prints the fingerprint of the certificate authority (CA) for each install. An Owner then helps with the next step, adding other CAs that a proxy might still serve. One trigger for that step is a printed fingerprint that an Owner doesn't find under **Certificates** on the tunnel's page. Finally, the engineer hands over the list, and the Owner compares **Certificates** with it and checks each token. If an Owner's account could be compromised, it gets secured before any of this starts.